**Decision guide: fields on a Claude API federation rule and issuer**

Workload Identity Federation lets a workload trade its identity token for Claude API access. An issuer describes who signs the tokens, and a rule states which tokens are accepted. These questions settle the main choices when you define both with the Anthropic Terraform provider.

*Does the issuer always format the token's subject the same way?* If so, use `subject_prefix`, and have it name your organization or project along with the branch or environment. A value with no trailing `*` must equal the entire subject. GitHub Actions writes subjects in more than one format, so matching on claims suits it.

*Do your workloads mint tokens with a custom audience?* That is the only case for setting `audience`.

*Must the rule hold in every workspace of the organization?* Only then choose `applies_to_all_workspaces`. Otherwise prefer `workspace_id`.

*Where should signing keys come from?* Leave them to OIDC discovery, as this issuer does:

```hcl
resource "anthropic_federation_issuer" "github" {
  name       = "github-actions"
  issuer_url = "https://token.actions.githubusercontent.com"
}
```

Keys placed inline in the issuer's `jwks` attribute rotate only when you edit the configuration, so avoid them.

*Which scope does the workload need?* The API accepts two values for a rule's `oauth_scope`: `workspace:developer` and `workspace:inference`. For anything else, including `org:admin`, create and maintain the rule in the Claude Console.